**Commercial Counsel plugin quick start**

The Commercial Counsel plugin (`commercial-legal`) in Anthropic's claude-for-legal repository has a quick start of three steps. The first is to get interviewed, so the plugin learns how the team works. The second is to review a contract by passing a file name to the review command. The third is to see what is renewing.

```
/commercial-legal:cold-start-interview
/commercial-legal:review vendor-msa.pdf
/commercial-legal:renewal-tracker
```

The file `vendor-msa.pdf` is the README's example of a contract to review.